# Method notes: running your own prompt cache experiment on the Claude API

Anthropic's cache duration measurements offer a template for comparing the 5-minute and 1-hour prompt cache on a workload of your own. Four practices carry over.

**Price from `usage`.** Compute cost from each response's `usage` fields at the list prices of the model under test. For Claude Sonnet 5.5 those are, per million tokens, $2 USD for input, $2.50 for a 5-minute write, $4 for a 1-hour write, $0.10 for a cache read, and $10 for output.

**Note where the pauses land.** On Claude Sonnet 5, whose cache reads were priced at $0.20 USD per million tokens, a 20-issue triage session on the 5-minute cache cost $0.60 with no pauses, $0.69 with 5% of turns paused, and $0.99 with 10%. The 1-hour cache cost $0.70, $0.70, and $0.71. The near tie at 5% came from that random draw, whose pauses fell on small prefixes.

**Keep inputs equivalent.** The Claude Sonnet 5.5 runs replaced the job's one animated GIF with a PNG of its first frame. The swap is neutral because the API uses no other frame and counts both as the same number of input tokens.

**Include a control.** A test on October 20, 2026 wrote a 10,000-token system prompt to the 5-minute cache on Claude Fable 5.1, Claude Opus 5.5, Claude Sonnet 5.5, and Claude Haiku 5.5, three times each. A `max_tokens: 0` request at minute 4 produced no output, read the full entry, and wrote nothing, and a request at minute 8 still read all of it. In the control without that request, the minute-8 request read nothing and rewrote the prefix in all 12 trials.